**Are `degraded` and `not_ready` two words for the same problem? I'm writing notes for teammates who run self-hosted Claude Managed Agents with Docker Compose.**

No, the server's readiness check uses them for different situations, and each has its own first step.

If the answer stays `degraded`, ask whether `docker compose up` ran in a terminal where `ANTHROPIC_BASE_URL` is `http://127.0.0.1:8400`. If so, the server is calling itself instead of the Claude API, and rerunning `docker compose up -d` where the variable isn't set fixes it. If not, the server log shows what failed:

```bash
docker compose logs -f cma-server
```

With `not_ready`, read the answer itself and find the check whose state is `failed`. A failed `upstream` means the Claude API rejected your Claude API key. A failed `database` means a rejected login or an open connection that broke.